A translation tool for a publisher's in-house editors runs in a workspace that is set to **Legacy ZDR** (Legacy Zero Data Retention) and has never had a bucket. Its owner wants to turn on Enterprise Frontier Safeguards (EFS) and worries about what is kept during the changeover.

EFS is in beta on Claude Platform. In the general case, Sealed Safety Data (encrypted prompts, responses and model reasoning) might go to Anthropic-managed storage until the bucket selection takes effect.

This workspace falls under an exception. It already exists, it is on **Legacy ZDR**, and it receives its first bucket while EFS is being turned on. Until the selection takes effect, Anthropic keeps no more of its data than it would on Legacy ZDR. A newly created workspace doesn't qualify, even in an organization that has a Legacy ZDR arrangement.